During code review of a flight check-in assistant, someone asks what the reply should contain for browser actions the app deliberately held back after an earlier one failed. The draft has an ID and a friendly sentence.

For the browser toolset, in beta in Anthropic's Python and TypeScript SDKs, a loop written without the tool runner must put three things in the answer to a skipped call. First, `is_error` is true. Second, `toolset_name` is copied from the skipped call. Third, the content is the exact text that the browser use tool requires: `Not executed: an earlier action in this turn failed.` A paraphrase is not that text.

```typescript
results.push({
  type: "tool_result",
  tool_use_id: call.id,
  toolset_name: call.toolset_name,
  content: "Not executed: an earlier action in this turn failed.",
  is_error: true
});
```

In Python the block has the same keys, with `"is_error": True`.